**Decision guide: which `auth:` mode for Claude for Foundation Models?**

Claude for Foundation Models is a beta Swift package that lets apps on iOS 27, macOS 27, visionOS 27 and watchOS 27 (all beta) use Claude through Apple's `LanguageModelSession`. Every `ClaudeLanguageModel` receives its credential through the `auth:` parameter, which has three modes.

*You are shipping an app and have no server.* Choose `.appAttest(clientID:)`, the recommended mode. Through App Attest, each install proves that it is a genuine, unmodified copy of your app. Usage bills to your workspace, no key travels in the binary, and no developer backend is needed. The mode works in development and in production, but only on a physical device. It has three prerequisites: the team ID and bundle ID registered in the Anthropic console, the entitlement `com.apple.developer.devicecheck.appattest-environment` (which needs an explicitly registered App ID), and real hardware. The client ID that the console issues is public configuration, so embedding it in the app is safe.

*You are iterating in the simulator.* Choose `.apiKey`. Simulators and hardware lacking a Secure Enclave throw `ClaudeError.attestationUnsupported` under App Attest. Never release with a bundled key, because it can be extracted from a shipping app.

*You run your own backend.* Choose `.proxied`. The relay at `baseURL` adds the credential on the server, so the app carries no key. The `headers` go out with every request so the relay can authorize the caller; pass `[:]` when it needs none.

```swift
ClaudeLanguageModel(name: .sonnet5, auth: .appAttest(clientID: "clid_..."))

ClaudeLanguageModel(name: .sonnet5, auth: .apiKey("..."))

ClaudeLanguageModel(
  name: .sonnet5,
  auth: .proxied(headers: ["X-App-Token": "..."]),
  baseURL: URL(string: "https://api.yourapp.com/claude")!
)
```